State or federal courts in San Francisco, California are the only venue for a dispute between an entrant and Anthropic over these promotion rules, and both sides submit to the personal and exclusive jurisdiction of those courts. California law governs how the terms are read. This choice of law and forum belongs to the Official Rules of the Claude 4 Invite Sweepstakes, held in 2025.